**Q: Zoom Video SDK, iOS. What do I supply at the join step?**

A session name (also called a topic) and a display name. The Zoom plugin, a partner-built Claude plugin in Anthropic's knowledge-work-plugins repository, words the step this way in its iOS Video SDK lifecycle guide: "Join session with session name/topic and display name." Joining is the third item in that guide's operational sequence. By then the app has already requested a token from its backend, initialized the Video SDK and attached its delegates. Once the join success callback arrives, the app can move on to starting local media.